**Checking an older tunnel before a new Claude Enterprise setup**

Before an engineer deploys the MCP tunnel stack for Claude Enterprise, any tunnel that already exists in claude.ai deserves a look, because one kind has its own upgrade path. Open the tunnel's page and check three things: whether **Connect tokens** is missing, whether **Beta token** appears, and whether there is a **Beta** badge. A yes to any of them identifies a research preview tunnel, and "Upgrading from research preview" is the guidance to read first.